Generating names from repository paths calls for some cleanup before they are used for Claude Platform's Workload Identity Federation (WIF) resources. A string like `my-org/my-repo` contains a slash, which is not allowed, and an empty string or one over 255 characters is out of range. Collisions count only within one organization and one resource type: service account, federation issuer or federation rule. The character requirement that every such name must meet is the pattern `^[a-z0-9-]+$`.